Restarting Claude Code also restarts the MCP server that comes bundled with the Zoom plugin from the anthropics/knowledge-work-plugins repository. That restart is the last of three checks, coming after making sure the plugin is switched on and making sure `ZOOM_MCP_ACCESS_TOKEN` has a value. The plugin's "Common Errors — Zoom MCP Server" guide recommends this sequence when the Zoom MCP server is missing from the client.